Routines in Claude Code were the subject of "Stop babysitting your agents", a session at Code w/ Claude 2026. The session's description says that routines turn Claude Code into a proactive teammate. In that account, Claude Code reads a developer's repository and opens a pull request (PR) before the developer has opened their laptop. This characterization of routines is the claim made in the session listing.